If the Claude Platform `ant` CLI seems to disregard the active profile, or the one selected through `ANTHROPIC_PROFILE`, check stderr for a note saying that API requests are using a credential from the environment. Such a credential takes precedence over both of those profile choices. The two variables with this effect are `ANTHROPIC_AUTH_TOKEN` and `ANTHROPIC_API_KEY`.